**`base_url` on a `vertex` upstream**

`base_url`, when set on a Claude apps gateway upstream with `provider: vertex`, overrides the aiplatform endpoint that the gateway uses for Google Cloud's Agent Platform. One use is Private Service Connect. The upstream is an entry in the `upstreams` list of `gateway.yaml`, and `<endpoint-name>` in the example below is a placeholder to replace.

```yaml
upstreams:
  - provider: vertex
    region: us-east5
    project_id: example-prod
    auth: {}
    base_url: https://us-east5-aiplatform-<endpoint-name>.p.googleapis.com/v1
```